**Q: Inherited an on-call channel. Claude Tag posts things on a schedule and whoever set that up has moved teams. How do I see what's running and turn one off?**

Ask Claude Tag which routines are set up in the channel, and it lists them. Routines are its scheduled jobs, such as a recurring check of the alerting dashboard or a Monday on-call handoff. You don't need the person who created them: anyone in the channel can change or disable a routine by naming it. To stop the handoff, for example, name that routine in a message to Claude and ask for it to be disabled.